To learn what has been said about one subject across Slack channels, a user of the partner-built Slack plugin supplies that subject as a topic. The instructions Claude follows open with the line "Given the topic provided in $ARGUMENTS:", so `$ARGUMENTS` is where the topic comes from. This is the `find-discussions` command, defined in `partner-built/slack/commands/find-discussions.md` within Anthropic's knowledge-work-plugins repository on GitHub.